**Can I manage an RBAC group in my Anthropic organization with Terraform, or is that only possible by hand?**

You can manage it as code. The Anthropic Terraform provider, developed in the GitHub repository anthropics/terraform-provider-anthropic, includes a resource named `anthropic_beta_rbac_group` that represents one RBAC Group in an Anthropic organization. Running `terraform init` installs the provider from the Terraform Registry for any configuration that uses `source = "anthropics/anthropic"`, which is the only official source address.

Keep the provider's status in mind before depending on it. It is in public beta and is pre-release software, and Anthropic notes that continued development may bring breaking changes that require you to update your configuration.